**If I switch on auto mode in Claude Code, nothing risky can run anymore, right? That's how I've been explaining it to my team.**

That overstates it. In Claude Code's auto mode, safeguards check higher-risk actions before they run and block the ones they flag as risky. The blocking applies to flagged actions, and Anthropic cautions explicitly that auto mode relies on classification systems and does not eliminate risk. A more accurate explanation for your team is that auto mode screens higher-risk actions ahead of execution, while some risk remains. Permission modes, allow and deny rules, and hooks decide what runs with or without your approval.